A junior developer at a paint manufacturer asks for permission to run containers on the host that links the color-formula server to claude.ai. It sounds like a small request, and the engineer checks what the permission would expose.

In a Claude Enterprise MCP tunnel deployed with Docker Compose, the secrets live in the `data/` directory of the deployment. The proxy's TLS key and the connect token are always there. The key of the certificate authority (CA) is there as well, unless the install uses your own server certificate.

Access to Docker should be treated as root access, so the request deserves the review that a root login on that host would get. The `data/` directory itself should be covered by the company's file-permission controls and its encryption-at-rest controls.